Per-request timeout configuration is a recommendation that the Model Context Protocol (MCP) 2026-07-28 specification makes to SDKs and other middleware. They SHOULD let a developer set the timeout for each request individually. The timeout in question is the period a sender waits for a success or error response; after it expires, the sender SHOULD cancel the request and stop waiting.